**A Slack mention gets a notice or silence instead of an answer**

When someone mentions Claude in a Slack channel and receives only a notice, or nothing at all, one possible cause is a scope still set to **Legacy (disabled)**. That value can remain on a scope, though nobody can choose it anymore. The selectable options are **New** and, for a workspace or channel, **Inherit**. All of these belong to the Claude Tag version setting, which is set per scope (channel, workspace or organization) at `claude.ai/admin-settings/claude-tag`.